**Q: When Claude Code's sandbox asks whether to allow a network host and I answer "Yes", it should remember that for the session, shouldn't it?**

Yes, from Claude Code 2.1.191 onward. That release improved the sandbox network permission dialog, the prompt that asks whether to allow a connection to a host. Hosts you allow with "Yes" are now remembered for the rest of the session instead of triggering a new prompt on every connection. Note the scope: the approval is remembered for the rest of that session. If you are being asked again on each connection to a host you already allowed, check whether your version is older than 2.1.191.